**`domain_already_exists` on my retry, but the first attempt failed with 503. Who created the entry?**

Your first attempt can account for it. A `503` from the Claude Tag API, which is a beta limited to Claude Enterprise organizations, doesn't tell you whether the change was stored. A request that adds a domain entry can be saved and still come back as `503`. If it was saved, resending it returns `domain_already_exists`.

Credentials work the same way: when the original add request was stored, the resend returns `credential_already_exists`. Resending the unchanged request with exponential backoff is the right move after a `503` on these requests, so have your retry code expect either code as the result of a stored first attempt. Keep the number of retries limited.